A real-estate listing generator runs Claude on Amazon Bedrock. Its web service makes the first call under one identity, and a separate worker with different credentials handles retries. The developer plans to pass the discount token from each refusal to that worker.

The design needs a change. The token is part of fallback credit, a beta feature that lowers the cost of retrying a refused request on another model. On Amazon Bedrock, including bedrock-runtime, and on Claude Models on Google Cloud (Google managed), the token is bound to your caller identity. Those platforms have no workspaces.

Send the retry under the same caller identity that made the refused request, either from the web service or from a worker running as that identity. Include `fallback-credit-2026-07-01` on both calls, pass the token as `fallback_credit_token`, and retry within 5 minutes.